Kofi, a backend developer, returns from leave and recalls that his team debated the retention policy in Slack. Nobody wrote the outcome into a document, and the channel has no Google Drive, Notion or Confluence hooked up. He starts scrolling through weeks of messages.

Claude Tag, which answers `@Claude` messages in Slack, can handle this without any connection to an outside docs tool. Kofi posts in the channel where the debate took place:

```text
@Claude what did this channel decide about the retention policy, and when?
```

The answer comes from that channel's history and from Claude Tag's memory, the channel knowledge that accumulates over time. It appears in the thread with the source it came from, so Kofi can open what Claude read and confirm the decision.